**Q: My understanding is that the ip-legal clearance memo shows what it searched and admits what it didn't get to. Correct?**

Correct. The Similar marks check in the `/ip-legal:clearance` memo (ip-legal plugin, Anthropic's claude-for-legal repository) lists the sources searched with dates and the scope: classes, jurisdictions, exact versus fuzzy matching, and whether a design search was done. It also lists the adjacent word families swept, as confirmed with the user. These are substitutes a competitor would consider when the direct mark is unavailable. A table then gives each mark with its source, classes and goods/services, owner, status, first use and a note on why it matters. Any family not swept is listed explicitly as an input to the full professional search rather than silently skipped.